A backend developer wrote a small job runner that launches Claude Code as a child process. Now and then the runner drops its end of the input connection early. In those runs he finds a warning in the error log, yet the job still goes ahead, and he wonders whether something is broken.

This is the defined behavior of `claude -p`, Claude Code's non-interactive mode, which reads standard input (stdin). If Claude Code can't read stdin, for example because the process that started it disconnected its end, it prints a warning to stderr and continues with the prompt from the command line.

When the whole request is in the command-line prompt, the run proceeds with it. If his runner was meant to pipe in data, he should watch stderr for that warning and fix the connection.